Google Cloud (Google managed) and Microsoft Foundry (hosted on Anthropic) have identical model coverage for keep-tail compaction, the Messages API beta that sends recent turns word for word after a summary of older ones. Their common list matches the Claude API's apart from a single omission, Claude Mythos Preview. It therefore includes Claude Fable 5.2, 5.1 and 5; Mythos 5.2, 5.1 and 5; Opus 5.6, 5.5, 5, 4.8, 4.7 and 4.6; Sonnet 5.6, 5.5, 5 and 4.6; and Haiku 5.5. Microsoft Foundry (hosted on Azure) has its own shorter list.